**Q: Prompt chaining just means numbering the steps inside one long prompt, correct?**

That's mistaken. Anthropic's article "Best practices for prompt engineering for 2026" (November 10, 2025) states that prompt chaining cannot be implemented in a single prompt. Chaining breaks a complex task into smaller sequential steps, each with its own separate prompt. One prompt handles one stage, and its output feeds into the next instruction.

The article says chaining is typically implemented with workflows or programmatically. Code isn't strictly required, though, because you can supply each prompt manually after receiving the previous response. Listing reasoning stages inside one prompt is closer to what the article calls guided chain of thought, which is a different technique.